**Glossary for recovering Agent Sandbox on GKE**

These terms apply to self-hosted Claude Managed Agents on Google Kubernetes Engine, where each session gets a sandbox pod through the Agent Sandbox API.

**The move.** The six-step migration of sandboxes from API version `v1alpha1` to `v1beta1`. Step 4 patches every object so that it's stored as `v1beta1`, step 5 records `v1beta1` as the only stored version, and step 6 updates owner references.

**Cluster that upgraded first.** A cluster that reached 1.37.2-gke.1325000 with the move unfinished. It needs recovery, which begins with the version listing and always finishes with the migration check.

**Version listing.** The output of this command, which selects the fix:

```bash
kubectl api-versions | grep agents.x-k8s.io
```

**Stored-version fix.** The remedy when the listing shows both versions. Run step 5, repeat the listing until `v1beta1` stands alone, and then apply the fix for that result. It could make every object of a type unreadable. Consult Google Cloud support beforehand, unless step 4 patched every object on 1.36.3-gke.1767000 or a later 1.36 version.

**`v1beta1`-only result.** A listing that calls for a choice per environment. An environment whose install still uses `v1alpha1` gets its sandbox chart reinstalled. Any other environment needs step 6 alone.

**`failed to convert object version`.** A message in the log of the dispatcher, the component that assigns sandbox pods to sessions. It appears while a resource type still records `v1alpha1`, and during that time no sandbox starts or resumes.

**`no matches for kind "SandboxTemplate"`.** The way `helm upgrade` fails when GKE removed `v1alpha1` before an environment was switched. The answer is a reinstall of the sandbox chart.